**Q: My understanding is that the Prospect Summary leaves out fees and allocation comments. Is that so, and what does it contain?**

Yes. The Prospect Summary from the prospect-intake skill in Anthropic's Claude for Financial Advisors plugin carries no asset mix or allocation commentary, no fees, and no performance or return claims. It confirms "here's what we received and understood," nothing more. The document is plain-English and prospect-facing, with three sections. Accounts in Scope lists the account types or registrations reviewed, with no account numbers and no custodian internals beyond what's needed to identify the account type. Holdings Snapshot gives a high-level view of what's held, by account. Total Assets Under Review is the sum across all accounts.